Out of the box, no role is exempt from Inference hooks, the Claude Enterprise feature that asks your AI security server for an allow or deny verdict. Every governed request gets inspected, except when **Inspect** is on **Only selected roles**. Exempting a member has a wider effect if the beta **Check files** setting is on, because that member's files go unchecked and the organization's size limit for files stops applying to them. The control for these exemptions is the exclusion list under **Who is inspected**, which is empty by default.